**I'm writing an MCP gateway that receives agent identity tokens from a self-hosted Claude Managed Agents server. Where do I get the key to verify the JWT signature?**

Fetch the key set that the server's operator publishes at `<issuer>/.well-known/jwks.json`. With the issuer `https://agents.example.com`, that's `https://agents.example.com/.well-known/jwks.json`. There's one exception: when the server sets `jwks_uri`, the key set lives at that URL instead.

Read `kid` from the token's header and pick the key in the set with the same ID. The signature has to verify under that key, or the request should be refused. If the key is RSA, the algorithm is `RS256`. Don't point your gateway at the Managed Agents server's own address for keys, because that server doesn't serve them at the paths receivers fetch.